Claude Managed Agents self-hosted sandboxes, in beta, carry two "Not eligible" statuses: one for HIPAA and one for zero data retention (ZDR), the latter excepting self-hosted Managed Agents under Legacy ZDR. To see which API calls fall under those statuses, look at the path. The three applicable endpoints are `/v1/environments`, `/v1/sessions`, and `/v1/agents`.